The `urls` setting under `agent_identity.wag.authorization_servers` holds MCP server URLs for workload authorization grants (beta, per-agent OAuth tokens) in self-hosted Claude Managed Agents. It doesn't limit where MCP requests go. Anyone who can save an agent or start a session can have the server send MCP requests to any path on allowed hosts and ports.

```yaml
agent_identity:
  wag:
    authorization_servers:
      - issuer: https://login.example.com
        urls:
          - https://mcp.example.com/tickets
```